**How wide does ZDR reach on Bedrock, Google Cloud and Foundry?**

*Architect asks:* Some of our end customers are approved by Anthropic for zero data retention (ZDR) and some aren't. We reach Claude through cloud platforms. Can both groups share one cloud account?

*Answer:* Don't assume so. On Amazon Bedrock, Claude Models on Google Cloud (Google managed), and Microsoft Foundry, ZDR can cover the whole account, project, or subscription. Because of that scope, ask your Anthropic account team how to send the approved end customers' traffic. For Claude Models on Google Cloud (Google managed), one rule is explicit: keep ZDR off the project that serves end customers who aren't approved. Contact the account team before you accept the Platform Zero Data Retention terms.